**What `builtin` doesn't undo**

`builtin` is the `sshTransport` value that puts every host on Claude Desktop's built-in SSH client. Going back to it on a Windows device undoes nothing that was written while the OpenSSH client was in use. Three things stay in place: saved passwords, new entries in the user's `known_hosts` file, and tightened access lists on key files. The setting changes the client and leaves those changes as they are.